"Pipeline," in the context of the Claude Tag API, means the scripts or the Terraform configuration that call that API. The API is in beta and is offered to Claude Enterprise organizations only. The term matters for Claude Tag read-only mode, the organization setting that makes the pipeline the main source of Claude's settings. It does so by limiting the manual changes that people can make to Claude Tag in claude.ai and Slack.